**Why one MCP tunnel service mounts single files**

Mounting all of `./data` might look simpler than listing files, but one service in a Claude Enterprise MCP tunnel's Compose file must not have it. That service has to stay unable to read the tunnel client's connect token and the key of the certificate authority (CA). It sees exactly `./config/mcp-proxy.yaml`, `./data/tls.crt` and `./data/tls.key`, each read-only, and starts with `-config=/etc/mcp-gateway/config.yaml` and `-tunnel-domain=${TUNNEL_DOMAIN:?}`. This is the stack's proxy, `mcp-proxy`.